Two developers at a construction firm disagree. One says that Microsoft Foundry lets their bid-tracking agent browse tender websites with Claude Opus 5.6, and the other says that the model isn't an option there. Each is thinking of a different hosting type.

Their agent uses the browser and computer use SDK toolsets, beta classes in the Python and TypeScript SDKs that connect Claude to a browser or desktop through the Messages API. On Microsoft Foundry, the supported models depend on hosting. Foundry hosted on Anthropic has the same 14 models as the Claude API, Claude Opus 5.6 among them. Foundry hosted on Azure has only seven: Claude Opus 5.5, 5 and 4.8, Claude Sonnet 5.6, 5.5 and 5, and Claude Haiku 5.5.

They need to establish which hosting the firm uses. Claude Opus 5.6 and the Claude Fable and Claude Mythos models require the Anthropic-hosted option.